**Q: I added the Linear MCP server to my Claude Managed Agent and now creating a session returns a 400 listing some blocked hosts. I assumed declaring the server on the agent was enough?**

Declaring it is not enough when the environment (the sandbox config) uses `limited` networking. The environment also has to permit the MCP servers that the agent declares, and you have two ways to do it:

- Set `allow_mcp_servers: true`.
- Put every MCP server domain in `allowed_hosts`.

With neither in place, session creation fails with a 400 error that names the blocked hosts, which is the error you're seeing. If you take the `allowed_hosts` route, the list has to cover all the declared servers, so compare it with the hosts named in the error and add whichever are missing.